`allow_mcp_servers` and `allow_package_managers` are read-only Booleans under `config.cloud.networking.limited` in the `anthropic_beta_environment` data source of the Anthropic Terraform provider (public beta). Each extends the `allowed_hosts` array, the list of domains the container can reach. `allow_mcp_servers` permits outbound access to MCP server endpoints configured on the agent. `allow_package_managers` permits outbound access to public package registries (PyPI, npm, etc.).

```text
config.cloud.networking.limited.allow_mcp_servers
config.cloud.networking.limited.allow_package_managers
```